A developer at a small startup has been running into usage caps while working with Anthropic's coding tool, and her backend also calls Claude Opus through the API. She asks whether anything changed recently.

Two limits changed. At Code w/ Claude SF 2026, its annual developer conference, Anthropic announced that it had doubled rate limits on Claude Code and raised API limits for Claude Opus. The wording differs between the two: the Claude Code limits were doubled, while the Claude Opus API limits were described as raised. Anthropic's stated purpose was to let developers, startups, and enterprises build more reliably at scale. Its recap dated May 12, 2026 said "Both changes are now live," so as of that date the higher limits were already in effect and were not merely a future plan.